**Decision guide: does the RelayOrb plugin cover your task?**

Someone considering the RelayOrb plugin in the Claude marketplace can compare their task with what its listing describes. The plugin ships a component named relayorb and a connector named Relayorb, the latter connecting to mcp.relayorb.com.

*You need a gateway configuration or model routes.* Generating RelayOrb gateway configurations is the first job in the plugin's summary, and the relayorb component is described as setting up RelayOrb model routes.

*You want to control what an app spends.* Configuring app rates and spending limits is among the tasks listed for relayorb. The plugin also checks request reservations against app budgets.

*A reservation is being held and you want to know why.* Diagnosing held reservations is named in the listing as one of the purposes of relayorb.

*You want to capture or replay an MCP server.* MCP is the Model Context Protocol. The RelayOrb plugin sets up local MCP recording, and relayorb can record or replay a local stdio MCP server, meaning one that runs locally and communicates over standard input and output. The listing attaches both qualifiers, local and stdio, to this task.

*You need to tell the pieces apart.* RelayOrb, with a capital O, is the plugin's name. Relayorb is the connector to mcp.relayorb.com, and the all-lowercase relayorb is the component for routes, rates, limits, held reservations and recording. The plugin's marketplace page offers an "Add to Claude" link.